"Third-Party Link Behavior" is the last of four entries in the virtual-agent web troubleshooting guide of the Zoom plugin, a partner-built Claude plugin. It offers one thing to avoid and one thing to prefer. The guide advises avoiding fragile `defer` script behavior when startup triggers external links. It also advises preferring explicit handling for two kinds of link flow, those that use `target="_blank"` and those that use `window.open`.